**Claude Code apparently has a Skill for the Claude API built in. So are Anthropic's `pptx` and `docx` Skills in there too?**

You're right about the first part, but the document Skills are absent. The Claude API skill, which is open source, comes bundled with Claude Code as one of the built-in commands and Skills that ship with the product; the full list is at https://code.claude.com/docs/en/commands.

Anthropic's pre-built document Skills for PowerPoint, Excel, Word and PDF are not available in Claude Code. They are supported on claude.ai and on the Claude API, where you reference them as `pptx`, `xlsx`, `docx` or `pdf`. Within Claude Code you can still add custom Agent Skills, which are directories containing a `SKILL.md` file.